**Replaying stored conversations without losing reasoning**

Imagine a team that records Claude Fable 5.2 conversations under one account and replays them under a second, unlinked account. The replayed requests lose the model's earlier reasoning. To avoid that, route every replay through the originating account or one linked to it. The rule behind this is that the API drops Claude Fable 5.2 `thinking` blocks produced by another account.